Deciding whether to bid on a job starts with knowing what the customer asked for and whether the plant can build it. Anthropic's Claude for Manufacturing plugin handles this by turning a request for quotation, even a photographed print or an email thread with the real requirement four messages down, into a uniform form traced to files and pages. Omitted requirements and conflicting ones are listed separately because they call for different responses. A failed capability check identifies the specific constraint, and the bid or no-bid output is only a recommendation. The skill doing this is `customer-inquiry-intake`.